**Saying that a repeated call does nothing extra**

Kwame writes a Model Context Protocol (MCP) server for a greenhouse's climate controls. Setting the thermostat to 22 degrees twice leaves it at 22, whereas his "add water dose" tool waters the plants again on every call. He wants the tool definitions to show this.

The property is `idempotentHint`, one of the `ToolAnnotations` placed in a tool's `annotations` field in MCP specification version 2026-07-28. When `true`, calling the tool repeatedly with the same arguments has no additional effect on its environment. The default is `false`, which already fits the watering tool. The thermostat tool gets:

```json
"annotations": {
  "readOnlyHint": false,
  "idempotentHint": true
}
```

The property has meaning only when `readOnlyHint == false`. It is a hint rather than a promise, so a client should never use it for tool use decisions if it arrives from an untrusted server.